`Memory | MemoryPrefix` is the entry type of a listing from a Claude Managed Agents memory store (public beta), so a loop over the results has to inspect `type`. An entry of type `"memory"` is a text file with metadata including `path`, `content_size_bytes` and `content_sha256`. An entry of type `"memory_prefix"` is a directory-like node in a hierarchical listing and has just a `path`. In Python:

```python
for m in client.beta.memory_stores.memories.list(store.id, path_prefix="/"):
    if m.type == "memory":
        print(m.path, m.content_size_bytes, m.content_sha256)
    else:  # "memory_prefix"
        print(f"{m.path}/")
```